**Web search summarization in Claude Code**

Web search summarization is a security feature built into Claude Code. Search results are summarized rather than passed as raw content directly into the context. The aim is to reduce the risk of prompt injection, where instructions embedded in content the agent processes influence its behavior. For web searches, the concern is malicious web content carrying such instructions.